# Decision guide: will monthly API credits pay for this `claude -p` run?

Max, Ultra, and Team plans include monthly API credits, held in a Claude Console organization linked to the plan. Their purpose is building your own apps and agents on the Claude Platform. Whether they cover `claude -p` or the Claude Agent SDK depends on what starts the run and how it authenticates. Ask these questions in order.

**1. Is it an interactive Claude Code session?**
If so, the credits don't apply, whether the session is in the terminal, an IDE, the desktop, or the web. They also don't pay for extra usage once you have hit your plan's limits.

**2. Was the run launched by the Claude Code GitHub Action, an IDE extension, or the Claude desktop app?**
Those runs are classed as Claude Code usage. The credits don't cover them, and passing `-p` doesn't change that.

**3. Are you running it yourself while signed in with your Claude plan?**
Then `claude -p` and Agent SDK usage count against the plan's usage limits. The API credit balance isn't touched.

**4. Are you running it yourself with an API key from the linked Console organization?**
This is the covered case. The usage is billed as Agent SDK usage, so the credits pay for it.

| Situation | API credits used? |
| --- | --- |
| Interactive Claude Code | No |
| GitHub Action, IDE extension, or desktop app run, with or without `-p` | No |
| You run `claude -p` or the Agent SDK, signed in with your plan | No; plan limits apply |
| You run `claude -p` or the Agent SDK with a linked organization's API key | Yes |